`references/checklists.md` is the investigation checklists file of the `incident-investigate` skill, part of the claude-tag-oncall plugin in Anthropic's claude-tag-plugins GitHub repository. Two of its lists deal with reading data correctly. "Is it real?" rules out the ways a healthy system can produce an alarming graph before an alert is treated as an outage, and "Common measurement traps" covers ways numbers mislead. The file tells Claude to run through whichever list is relevant whenever a number is surprising, and to do so before posting that number as a finding.